# How to find the newer counterpart of a previous-generation Voyage AI model

Projects that pair Claude with Voyage AI by MongoDB may still name older embedding or reranking models. These steps identify the successor of each.

**1. Match the text embedding models.** The names do not always line up by number: `voyage-4` follows `voyage-3.5`.

| Previous generation | Latest generation |
| --- | --- |
| `voyage-3-large` | `voyage-4-large` |
| `voyage-3.5` | `voyage-4` |
| `voyage-3.5-lite` | `voyage-4-lite` |
| `voyage-code-3` | `voyage-code-4` |

**2. Compare their limits.** All eight models have a 32,000-token context. Each defaults to 1024-dimension vectors and also supports 256, 512 and 2048.

**3. Look at multimodal usage.** `voyage-multimodal-3` is the previous generation of `voyage-multimodal-3.5`. The older model vectorizes interleaved text and content-rich images, for example screenshots of PDFs, slides, tables and figures, at 1024 dimensions only. The newer model handles video as well, and offers 256, 512 and 2048 alongside its 1024 default. Both have 32,000 tokens of context and use `multimodal_embed()`.

**4. Match the rerankers.** These models order a list of documents by relevance to a query through `rerank()`. `rerank-2.5` precedes `rerank-3`, and `rerank-2.5-lite` precedes `rerank-3-lite`, the variant optimized for latency and cost. All four have a 32,000-token context.

**5. Confirm lifecycle status.** For the previous-generation text models, the MongoDB documentation page "Model deprecations, lifecycle states, and support" gives each model's status and recommended replacement.